# Worked example: the RDS database for Claude apps gateway

Claude apps gateway, the private endpoint that Claude Code developers sign in to, keeps its store in Postgres. Anthropic's AWS example (a working illustration, not a supported production deployment) uses Amazon RDS for PostgreSQL 16. The commands assume `PRIVATE_SUBNETS` holds two private subnet IDs and `DB_SG` holds the database security group.

A subnet group places the database in the private subnets, and a parameter group in the `postgres16` family sets `rds.force_ssl=1`, which makes the server refuse plaintext connections.

```bash
aws rds create-db-subnet-group --db-subnet-group-name claude-gateway-db \
  --db-subnet-group-description "Claude gateway" --subnet-ids $PRIVATE_SUBNETS

PG_VERSION=16
PG_FAMILY="postgres${PG_VERSION}"
aws rds create-db-parameter-group --db-parameter-group-name claude-gateway-db \
  --db-parameter-group-family "$PG_FAMILY" \
  --description "Claude gateway - require TLS on every connection"
aws rds modify-db-parameter-group --db-parameter-group-name claude-gateway-db \
  --parameters "ParameterName=rds.force_ssl,ParameterValue=1,ApplyMethod=immediate"
```

Next comes the instance, with encrypted storage and no public address:

```bash
PGPASS="$(openssl rand -hex 24)"
aws rds create-db-instance --db-instance-identifier claude-gateway-db \
  --engine postgres --engine-version "$PG_VERSION" \
  --db-instance-class db.t4g.micro \
  --allocated-storage 20 --db-name claude_gateway \
  --master-username gateway --master-user-password "$PGPASS" \
  --db-subnet-group-name claude-gateway-db \
  --db-parameter-group-name claude-gateway-db \
  --vpc-security-group-ids "$DB_SG" \
  --no-publicly-accessible --storage-encrypted
```

While this command runs, the password passed to `--master-user-password` shows up in the process table and in audit or EDR (endpoint detection and response) logs. On a shared or monitored host, put it in a file with mode `0600` and supply that file through `--cli-input-json`.

The instance can take several minutes to come up. Once it is available, read its private endpoint and build the connection string:

```bash
aws rds wait db-instance-available --db-instance-identifier claude-gateway-db
DB_HOST="$(aws rds describe-db-instances --db-instance-identifier claude-gateway-db \
  --query 'DBInstances[0].Endpoint.Address' --output text)"
GATEWAY_POSTGRES_URL="postgres://gateway:${PGPASS}@${DB_HOST}:5432/claude_gateway?sslmode=verify-full"
```

The `sslmode=verify-full` setting is the client's half of the TLS arrangement. With it, the gateway encrypts the connection and checks both the chain and the hostname of the RDS server certificate.